An in-house lawyer at a logistics company has just seen a contract dispute end. She wants it off her list of live cases, but she does not want to lose what happened or what it cost, since the next dispute may look similar.

The matter-close skill in the litigation-legal plugin, part of Anthropic's claude-for-legal GitHub repository, handles this. Invoked as `/matter-close`, it closes a litigation matter by capturing three things: the outcome, the final exposure and the lessons learned. It then archives the matter out of the active portfolio, and the record is kept rather than deleted.

The skill needs one argument, the slug, which is the short identifier of the matter. The slug is required; its argument hint is `[slug]`.